**Design note: one OpenTelemetry dashboard for Claude across platforms**

*Scope.* OpenTelemetry spans come from both the Claude API (API spans) and the Anthropic SDK (SDK spans). Support is stable on Microsoft Foundry, Claude Models on Google Cloud in its Anthropic managed and Google managed forms, Claude Platform on AWS, Amazon Bedrock including bedrock-runtime, and the Claude API itself. One dashboard can therefore cover all of these deployments.

*Platform dimension.* The string attribute `gen_ai.provider.name` is on every span and names the platform that serves the request. It has three values:

| Value | Platform |
| --- | --- |
| `aws.bedrock` | Amazon Bedrock, including `bedrock-mantle` |
| `gcp.vertex_ai` | Claude Models on Google Cloud (Google managed) |
| `anthropic` | All other platforms |

Because `anthropic` is shared, this attribute alone does not distinguish Microsoft Foundry or Claude Platform on AWS from the Claude API.

*Ownership dimensions.* Spans can carry `anthropic.organization.id`, the organization ID, and `anthropic.workspace.id`, the ID of the workspace where the work runs. Both are strings, and the dashboard groups by them when they are present.

*Tool panel.* The name of a tool span joins a fixed name and the tool's name with a space, as in `anthropic.tool_use bash`. The panel reads the text after the space to break those spans down by tool.

*Known risk.* Attributes follow OpenTelemetry's semantic conventions for generative AI, under `gen_ai.*`, where a convention exists, and Anthropic's own attributes use the `anthropic.` prefix. The conventions are still in development. The spans match commit `e57c543b` of September 24, 2026, so the dashboard's `gen_ai.*` queries are written against that commit.